Converting Java AutoValue classes to Records used to be hard for Spotify to automate, as were framework upgrades with breaking changes and configuration updates that depend on knowing the surrounding codebase. Spotify's earlier automation relied on deterministic scripts, which mostly covered simple modifications. Anthropic's customer case study lists these three migration types as examples of what Spotify now assigns to its background coding agent, which is built on the Claude Agent SDK.